**Retention still says standard after our admin clicked accept. Does it just take a while?**

*She accepted the Platform Zero Data Retention terms in the Verification Portal, and I planned to start routing eligible customers to their own workspace once the setting flips.*

Acceptance by itself won't flip it. When an organization doesn't have Legacy ZDR (zero data retention), its Claude Platform workspaces use standard data retention, and accepting the terms alone leaves that as it is. Separating traffic by workspace requires Legacy ZDR, so put the routing work on hold and ask your Anthropic account team about getting it. That conversation belongs before you split eligible end customers' requests from everyone else's. To confirm your status, check a new workspace's setting on the Claude Console's Data retention page.